`aws-external-anthropic:CallWithBearerToken` is route-less: it maps to no API route on Claude Platform on AWS. A principal needs it in order to authenticate with an API key, and a principal that uses only AWS SigV4 can go without it. Because the action does not bind to a workspace ARN, a workspace-scoped IAM statement cannot grant it. It belongs in a separate statement:

```json
{
  "Effect": "Allow",
  "Action": "aws-external-anthropic:CallWithBearerToken",
  "Resource": "*"
}
```